**After enrolling in Claude's centralized management, who creates company-wide Compliance API keys, and can a local admin reactivate one that was disabled?**

A parent organization owner creates them, and a local admin can't reactivate a disabled one. Both rules take effect once the company enrolls with a Claude Enterprise organization. The parent organization is the level that centralized management adds above a company's Claude Enterprise and eligible Claude Platform organizations. From enrollment on, its owners can create Compliance API keys that work across every organization. Admins of the individual organizations can't create such keys, and if a key has been disabled, they can't turn it back on.